Two teams at a ski resort are moving to Claude Opus 5.6 in the same month. One runs a lift pass bot on Claude Opus 4.1, where the model calls a purchase tool and hand-written code extracts the dates and skier count from the call. The other runs a lesson scheduler on Claude Opus 4.7. Both ask whether their argument-extraction code needs a look.

The values that Claude passes in a tool call are the tool input. The Claude Opus 5.6 migration checklist includes a step to check how your code reads tool input, and lists it for exactly two starting models: Claude Opus 4.5 and Claude Opus 4.1.

The lift pass team therefore reviews its extraction code and tests it on `claude-opus-5-6`. The step isn't on the scheduler team's list, though testing in a development environment applies to both.